Active users, as the Claude Enterprise Analytics API defines them, are determined day by day. Any one of three conditions is enough:

- The user sent at least one chat message in Claude.
- The user had at least one Claude Code session, local or remote, associated with the Claude Enterprise organization, that included tool use or git activity.
- The user had at least one Cowork session with tool use or message activity.